A podcast tool stores a token count next to every transcript in its database. Those numbers were measured on Claude Sonnet 4.6, and the code uses them to predict cost and decide whether a transcript fits in one request. The team is now migrating to Claude Fable 5.2 and intended to keep the column.

The stored values shouldn't be reused. When migrating from a model before Claude Opus 4.7 to a Claude Fable or Claude Mythos 5, 5.1, or 5.2 model, old counts are unsuitable for estimating costs or context window fit. The newer tokenizer counts roughly 30 percent higher, depending on content.

The team should recount each prompt through Claude's token counting endpoint with the model ID it plans to use. In Python:

```python
response = client.messages.count_tokens(
    model="claude-fable-5-2",
    messages=[{"role": "user", "content": transcript}],
)
```

The new `input_tokens` values replace the old column.